Going live without waiting for Anthropic's review is possible when everyone who will sign in belongs to your Claude Console organization. Those members aren't locked out if you later make a change that goes to review, but nobody outside the organization can sign in. You get this behavior by limiting a Sign in with Claude app (beta) to your organization under **Who can link**. If you open the app to outsiders later, members' sign-in can stop until the app is approved.